Comparing one member's chat use with their Claude Code or Cowork use means reading separate objects in the same row: `chat_metrics`, `claude_code_metrics` and `cowork_metrics`. Beside them sit `design_metrics`, `office_metrics` and `science_metrics`, plus `chat_cowork_unified_metrics`, split into `chat` and `sessions`, and an optional `claude_tag_metrics`. In the sample response, a `user` object with `id`, `email_address` and a `type` of `"user"` says whose row it is. Claude Enterprise organizations get these rows with a `read:analytics` key from the Claude API's List User Activity endpoint, `GET /v1/organizations/analytics/users`.